Before wiring Claude into a bakery's order-taking page, a freelance developer wants proof that one round trip works, from her Python backend and from a terminal.

A basic Claude Messages API call has three values: `model`, here Claude Opus 5.6, the recommended default; `max_tokens`, the limit on the response's length; and the messages. In the Python SDK:

```python
import anthropic

message = anthropic.Anthropic().messages.create(
    model="claude-opus-5-6",
    max_tokens=1024,
    messages=[{"role": "user", "content": "Hello, Claude"}],
)
print(message)
```

The `ant` CLI sends the same request from a shell, with hyphenated flags:

```bash
ant messages create \
  --model claude-opus-5-6 \
  --max-tokens 1024 \
  --message '{"role": "user", "content": "Hello, Claude"}'
```

Claude Opus 5.6 requires 30-day data retention unless the organization qualifies for zero data retention (ZDR), and a configuration that misses the requirement returns a 400 error.